An IT administrator, Yusuf, pushes most of his Claude Code configuration through managed settings, the configuration his organization deploys. He added `CLAUDE_CODE_RESTRICTED` to its `env` block, and the laptops act as if it were absent.

Claude Code reads that variable from the launch environment only, meaning the environment it is started from. It ignores the variable in the `env` of every settings file: user, project, local, and managed. The same rule holds for:

* `CLAUDE_CODE_EVEN_MORE_DANGEROUSLY_SKIP_PERMISSIONS`
* `CLAUDE_CODE_PROJECT_DIR_NAME`, on v2.1.234 or later
* `CLAUDE_CODE_WARN_DISK_FREE_GIB` and `CLAUDE_CODE_WARN_MEMORY_FREE_GIB`, which require v2.1.304 or later

Yusuf removes the entry from managed settings and arranges for the variable to be present before Claude Code starts, for example by exporting it in the shell that runs `claude`.